**Delete External Key (Claude API)**

Delete External Key is the Claude API operation that deletes an external key config. It is one of the six External Keys endpoints and the only one that uses the DELETE method. The config to remove is named by its ID, which goes at the end of the path:

```
DELETE /v1/organizations/external_keys/{external_key_id}
```